Getting JSON that matches a schema from a Haiku model on Claude Platform is possible with `claude-haiku-4-5-20251001` or `claude-haiku-5-5`. A Sonnet model can do the same job if it is `claude-sonnet-4-6`, `claude-sonnet-5`, `claude-sonnet-5-5` or `claude-sonnet-5-6`. All six follow a JSON schema included in the request through the feature named structured outputs.